The Oracle AI Data Platform Workbench Engineer Agent is a Claude Code plugin from Oracle whose marketplace listing describes two related abilities. First, it discovers the user's catalog and stores what it finds in what the listing calls a grounding cache. Second, it turns plain English into Spark SQL, which the listing describes as accurate. That accuracy claim comes from the listing itself.